A trademark paralegal notices that a competitor has launched a tool whose name sounds close to the company's registered mark. She wants a first-pass review started without filling in a long form.

In the ip-legal plugin from Anthropic's claude-for-legal repository, she types the infringement-triage command and follows it with the facts and the right at issue:

```
/ip-legal:infringement-triage "competitor launched a tool called APEXSEED in class 9 — we have APEXLEAF registered in class 9; likely confusion?"
```

If she has not yet worked out which right applies, she can give only the facts, or run the command with no argument at all:

```
/ip-legal:infringement-triage
```

In that case the skill asks which right is involved and asks for the facts. Either way, the result is a triage for an attorney to review, not a finding of infringement.